**Q: A Claude Code plugin that comes from npm fails with "npm did not load the script that saves it". npm works fine for everything else on my machine, and our team runs it through a wrapper script. Is the plugin broken?**

Check your npm setup first, because both fixes for this message are on that side. Claude Code's `npm did not load the script that saves it` error, shown for a plugin from npm, calls for npm 7 or later running on Node.js. Upgrade if your version is older.

Your wrapper matters as well. When a script wraps npm, it has to pass on the `NODE_OPTIONS` value that it receives. Edit the wrapper so that it forwards `NODE_OPTIONS` to npm.